A furniture marketplace already buys most of its computing from Microsoft's cloud and wants its listing-writer agent's model calls to go there as well. The developer had sketched a small relay service to redirect the traffic. A self-hosted Claude Managed Agents server needs no relay, because one setting, `inference.provider`, decides where model calls are sent.

It takes five values: `anthropic`, `bedrock`, `vertex`, `foundry`, and `gateway`. Left unset, it is `anthropic`. The matching environment variable is `CMA_INFERENCE__PROVIDER`. For Foundry, the YAML settings file reads:

```yaml
inference:
  provider: foundry
```

Foundry also needs either `inference.foundry.resource` or `inference.foundry.base_url`, but not both. A team on Amazon Bedrock would write `bedrock`, one on Google Cloud `vertex`, and one with its own model gateway `gateway`. Restart the servers after the edit and check that they started.